# Onboarding letter: reading turn-length logs for Claude agents

Welcome. You will be looking at how many tokens our agents on the Claude API produce per turn, and you will be tempted to set the output cap, the limit on one turn's length, near the typical value. Anthropic's repository-task measurements explain why we look at the tail instead.

When the cap was 128,000 tokens, just 0.56% of Claude Opus 5.5's turns ran past 16,384. Claude Fable 5.1 was at 0.46% and Claude Fable 5.2 at 1.7%. Those fractions look harmless, but an attempt ended by a 16,384-token cap almost always failed. Opus 5.5 passed 1 of 66 such attempts, Fable 5.1 passed 9 of 117, and Fable 5.2 passed 20 of 226.

Opus 5.5 shows the price of each choice. At its default effort, `medium`, on September 19, 2026, it solved 57.6% at 16,384 for $3 USD an attempt and 75.6% at 64,000 for $4 USD, at list prices. It solved 68.9% at 128,000; that and the 64,000 result were single runs with no attempt cut off, so the cap is not the cause.

Past 64,000 the tail nearly vanishes. Opus 5.5 topped out around 61,000 tokens. Fable 5.1 had 2 longer turns in 14,331, one hitting 128,000, and Fable 5.2 had 7 in 17,750, canceled and rerun attempts included.

Workloads differ, so check ours. Fable 5.1 at default effort solved 94 of 100 on a stratified SWE-bench Pro subset at both 16,384 and 64,000 (one run each, August 26, 2026, not comparable to the 482-problem set). On the internal repository tasks its attempts cost $8 and $13 USD at those caps, as a customer is billed with a 5-minute prompt cache.